A team running a support ticket analyzer in Go is moving it from Claude Opus 5 to Claude Opus 5.6. They plan a side-by-side comparison with identical requests, changing nothing except the model id, and assume the settings will match.

One unstated setting differs. Effort, the Claude API's cost-quality control that governs thinking depth, has a default that depends on the model. Claude Opus 5 defaults to `high`. Claude Opus 5.6, Claude Sonnet 5.6 and Claude Opus 5.5 default to `medium`. A request that never mentions effort thus runs at `high` before the move and at `medium` after it.

In the Anthropic Go SDK, the level is set with `Effort` under `OutputConfig` in the request. To compare both models at one level, the team should set `Effort` explicitly on each, for example `high` to keep what Claude Opus 5 was using by default.